**Test a Telemetry Destination and disabled destinations**

`POST /v1/organizations/telemetry_destinations/{destination_id}/test`, a beta organization endpoint of the Claude API, works on disabled telemetry destinations as well. The endpoint sends its test span, `anthropic.test`, to the disabled destination and reports the answer. Because a test does not change a destination's `state`, the destination remains disabled afterward.